A Claude Code user on an Enterprise plan may find higher levels missing from the `/effort` picker, or may ask for a level through `/effort` or `--effort` and be told that the session is running at a lower one. Effort is the setting for how many resources the model spends. The explanation is an organization limit that applies on top of whichever method set the effort: an admin has configured a maximum effort level for that model.